**Q: After installing dependencies for anthropic-sdk-ruby, I can go straight to `bundle exec rake test` with nothing else running, right?**

Not for most of the suite. CONTRIBUTING.md for the Anthropic SDK for Ruby says that most tests require a mock server set up against the OpenAPI spec. The mock server it links to is steady, at github.com/dgellow/steady, and the repository has a script that starts it:

```sh
$ ./scripts/mock
```

With that mock server in place, the command you named is the right one for running the tests:

```bash
$ bundle exec rake test
```